**Edit key policy** is the step of the AWS KMS Create key wizard where access is defined for a Claude customer-managed encryption keys (CMEK) key. Clicking **Edit** opens the policy, and the whole of it is replaced with the CMEK key policy. Because that policy gives the AWS account full admin control and grants the needed access, the two earlier permission steps get no key administrators, no key users and no **Other AWS accounts**. After **Finish**, the new key's ARN is copied for whoever adds the key in Claude.